**If my lead agent in Claude Managed Agents is pinned to `"us"`, can I leave the helper agents unpinned and let them tag along?**

That mix isn't allowed. In a `multiagent` configuration, which lets an agent hand work to other agents, both `subagents` and `workflows` carry a `predefined_agents` list. The lead agent and every agent named in those lists must agree on `inference_geo`, the model-level setting that pins the inference geo. Two arrangements are valid: all of them pin the same geo, or none of them has a pin.

For your setup, either give each listed agent `"inference_geo": "us"` in its `model` object, or remove the pin from the lead agent as well. A `"us"` lead with a `"global"` helper breaks the same rule. Claude Managed Agents is in beta.